A colleague sends Daniel the ID of a single agent job running on the newsroom's own hardware and asks him to look at it. His Go tool currently pages through all of the environment's jobs until it finds a match, which seems wasteful when the ID is known.

With the Anthropic Go SDK he can address one self-hosted work item directly. The beta method `client.Beta.Environments.Work.Get` sends GET /v1/environments/{environment_id}/work/{work_id}, and `client.Beta.Environments.Work.Update` sends POST to that same path when the item has to change.

```go
// getParams is an anthropic.BetaEnvironmentWorkGetParams
work, err := client.Beta.Environments.Work.Get(ctx, workID, getParams)

// updateParams is an anthropic.BetaEnvironmentWorkUpdateParams
updated, err := client.Beta.Environments.Work.Update(ctx, workID, updateParams)
```

Although the path contains {environment_id}, the string argument after `ctx` is `workID`. Both methods return `*anthropic.BetaSelfHostedWork`.